Two addresses are available when a wedding-album builder's agent fetches a photographer's gallery archive: the tidy link on the page, and the long one the browser ends up at after being forwarded. The developer isn't sure which to pass along.

For Claude's browser use tool (`browser_toolset_20260801`), where your application runs the browser and reports side effects in a `browser_state` block's `state_changes`, the `url` of a `download_started` entry is the second one: the final address serving the file, after redirects.

Don't copy it blindly. A remote server supplied that value, and it often carries signed credentials in its query string. The API renders `url` into text Claude reads, so strip any query parameters you don't want in Claude's context. Sanitize the value before reporting it, and also before using any of it in a filesystem path for the saved archive.